`--event-arg` supplies an argument to `events/poll` in the MCP Inspector CLI. Its value is JSON-parsed when it parses and sent as text when it doesn't, so `us-west1` below goes out as text. The poll ends in a usage error (exit `1`) if the event name is unknown, if the type is one that `events/list` reports under `excluded`, or if the type doesn't offer poll delivery. Events need protocol 2026-07-28 or later.

```bash
mcp-inspector --cli https://example.com/mcp --protocol-era modern \
  --method events/poll --event-name deploy.completed --event-arg region=us-west1
```